**I have a talk next week and my deck just moved from standalone Claude Design to Claude. Can I still present from it, ideally with presenter view?**

You can present it, but without presenter view. A moved slide deck has a play icon at the top right, and clicking it shows the deck full screen in a computer's browser. Presenter view isn't available for it, so plan your talk around the full-screen slides alone. Full-screen presenting applies only to slide decks: other pages moved from standalone Claude Design (claude.ai/design) have no full-screen mode, which matters if you intended to show a non-deck page from the project the same way.